**My scan is under 5 MB on disk, so is it fine for Bedrock?**

*I'm calling Claude via bedrock-runtime with scanned pages. I check the file size before sending and allow anything up to 5 MB. Correct?*

Measure the encoded string instead. On both Amazon Bedrock and Amazon Bedrock (bedrock-runtime), Claude vision has a per-image limit of 5 MB, and that figure applies to the base64-encoded image. Run your check after encoding.

Two more Bedrock conditions affect your design. First, base64 is the only accepted image source on these platforms, so you cannot switch to a URL source or a Files API `file_id` to move the bytes out of the request. Second, the total request size is lower there, so when you put several scans in one request, watch the combined payload as well as each image.